**Q: We have a hand-written HTTP client for the Claude API. How much has to be rewritten to point it at Claude Platform on AWS?**

The endpoints stay as they are, because Claude Platform on AWS (the Anthropic-operated platform accessed through an AWS account) exposes the same ones as the first-party Claude API. Three things change:

1. **Base URL.** The hostname follows the pattern `aws-external-anthropic.{region}.api.aws`, with your AWS region filled in.
2. **Authentication.** AWS provides this layer, through either SigV4 request signing or an API key.
3. **Workspace header.** `anthropic-workspace-id` identifies the workspace that a request targets. Inference and resource requests need it, and Admin API requests don't.

If you later adopt an SDK, its platform client (`AnthropicAWS` in Python, in beta) takes over SigV4 signing, URL construction and the workspace header.